Six kinds of legal and compliance risk are screened in every review, with or without a configured brand style guide. They are copyright concerns, testimonial issues, regulatory language, comparative claims, missing disclaimers and unsubstantiated claims. The instruction to check them every time comes from `brand-review`, the skill that Anthropic's Marketing plugin (in anthropics/knowledge-work-plugins) provides for reviewing marketing content against brand standards.